Personal Finance, Claude's US-only beta on the paid Pro, Max and Ultra plans, becomes unavailable when your paid plan ends: the page won't open, and Claude can't read your accounts in chats. The bank links themselves remain until you unlink them. If you don't expect to return, unlink your banks before the plan ends. If you do subscribe again, you'll find your banks and dashboard as you left them, although a bank may ask for a fresh sign-in.